**Tools in the Zoho Projects MCP connector**

The Zoho Projects MCP connector provides four tools, which its Claude marketplace listing names as follows:

- `ZohoMCP_executeTool`
- `ZohoMCP_getFeatures`
- `ZohoMCP_getSchema`
- `ZohoMCP_listTools`

Every name begins with the prefix `ZohoMCP_`. MCP is the Model Context Protocol, and the listing presents MCP tools as the means of controlling Zoho Projects data and task operations.